Where does a TypeScript developer declare the skills an agent carries? In Claude Managed Agents (beta), they go in the same object that names the agent, selects its model and sets its system prompt. Below, a `claude-opus-5-6` agent receives a pre-built skill and an organization's own skill, and the method that accepts them is `client.beta.agents.create`:

```ts
const agent = await client.beta.agents.create(
  {
    name: "Financial Agent",
    model: "claude-opus-5-6",
    system: "You are a financial analysis agent.",
    skills: [
      { type: "anthropic", skill_id: "xlsx" },
      { type: "custom", skill_id: "skill_abc123", version: "latest" },
    ],
  }
);
```